# Why a Zoom Video SDK Bot on Linux Needs a GLib Main Loop

An event loop is the part of a program that waits for events and hands them to callbacks. The "Session Join Pattern" example in the partner-built Zoom plugin (repository anthropics/knowledge-work-plugins) warns that the Zoom Video SDK internally uses Qt/GLib for event dispatching, so a Linux bot must run a GLib main loop. A loop such as `while (running) { sleep(); }` dispatches no SDK events, and callbacks like `onSessionJoin` will never fire.

The example's `main.cpp` starts the loop after joining the session:

```cpp
g_loop = g_main_loop_new(NULL, FALSE);
g_timeout_add(100, glib_timeout_callback, delegate);
g_main_loop_run(g_loop);  // Blocks here, SDK events dispatch on this thread
g_main_loop_unref(g_loop);
```

Because `g_main_loop_run` blocks, the program needs a way to leave it. The timeout callback provides one by polling `BotDelegate`, the example's class that receives SDK events:

```cpp
static gboolean glib_timeout_callback(gpointer data) {
    BotDelegate* del = static_cast<BotDelegate*>(data);
    if (!del->isRunning()) {
        g_main_loop_quit(g_loop);
        return FALSE;  // Remove this timeout source
    }
    return TRUE;  // Keep checking
}
```

Returning `TRUE` keeps the check going. Once `isRunning()` reports false, the callback quits the loop and returns `FALSE`, which removes the timeout source.

GLib is also a build dependency. The `CMakeLists.txt` for the project, named `ZoomVideoSDKBot`, requires CMake 3.14 and C++17. It locates GLib with `find_package(PkgConfig REQUIRED)` followed by `pkg_check_modules(GLIB REQUIRED glib-2.0)`, and it links the executable against `videosdk`, `${GLIB_LIBRARIES}` and `pthread`.